**Q: Recurring repo review with the Claude Agent SDK that builds on its last run. Any example?**

"Build a scheduled repository reviewer," an August 2026 recipe in the Claude Cookbook by Cody Anthony, is that example. It uses the Claude Agent SDK to build a review agent that runs on a schedule and is read-only, so it inspects the repository without changing it. For continuity, the agent resumes its session, picking up the earlier session when the next review comes around. Its results come back as schema-validated verdicts, meaning output that is checked against a defined schema, and those verdicts link each review to the previous one. You end up with a connected series of structured reviews of the same repository.